The Cyber Verification Program (CVP), Anthropic's program for verified security professionals, is offered through several routes. It is available on the paid Claude plans: Pro, Max, Ultra, Team, and Enterprise. Claude Console supports it too, provided billing has been set up. Beyond those, the program can be reached through linked cloud accounts and through third-party platforms.